**Same tree size, different signature**

A seasonal tax-free gift shop app sees no new Access Transparency events for months. Its developer's script skips signature work whenever the log's size matches the last run, and he asks whether an idle log can ignore a key replacement.

It cannot. The beta transparency log publishes checkpoints, which are signed statements holding the origin, tree size and root hash. When a new key replaces the ECDSA key, Anthropic makes the change on one date, called the switch date. It starts signing with the new key, and it reissues every organization's latest checkpoint under that key. Logs that have not grown are included.

An unchanged tree size can therefore come with a signature from a different key. A self-maintained verifier needs the new fingerprint and switch date added beforehand, and `axt-verify` users upgrade on that date.